**Why an async event loop is still needed alongside automatic tool execution**

Three tasks in a Claude Managed Agents Python app stay in your own async loop even when the SDK executes custom tools: sending the `user.message`, answering paused calls with confirmations, and displaying what the agent says. If that loop returns after a dropped stream, tool execution is stopped with it, so the loop must keep reconnecting until the turn ends. The component running beside it is the beta session tool runner, `client.beta.sessions.events.tool_runner`, which handles neither confirmations nor message display.